**Preparing Windows devices for Claude Desktop's virtual machine (Claude for Government)**

Certain Claude Desktop features run on a virtual machine, so Windows devices need preparation ahead of a Claude for Government rollout. Whether a given hardware model can handle the virtual machine is answered by downloading the readiness check and running it on one device. Separately, each Windows device needs a feature switched on, followed by a restart. That feature, which Cowork requires, is Virtual Machine Platform.